**Rolling out Git's SSH program in the right order**

Hannah, an endpoint engineer, plans to push registry values on Monday and the Git for Windows package later that week, so that Claude Desktop uses Git's `ssh.exe` for SSH remote sessions. That order breaks things: on a device that lacks the file, every SSH connection fails, and Claude Desktop's built-in SSH client doesn't take over.

With Claude Desktop 3.6556.1 or later, on devices with one user, the order is:

1. Install the client.
2. In application control policy, allow the client, the `ssh-keygen.exe` beside it, and Claude Desktop's sign-in helpers.
3. In machine policy (`HKLM\SOFTWARE\Policies\Claude`), set `sshClientPath` to the client's absolute path, such as `C:\Program Files\Git\usr\bin\ssh.exe`, and `sshTransport` to `system-openssh`.

If a bootstrap server delivers the configuration, it must return both settings to Windows devices.